**Comparison: The Finance and Workforce Skills in NetSuite SuiteSkills**

NetSuite SuiteSkills, a plugin in the Claude marketplace, is presented in its listing as "NetSuite skills for insights and workflows across your business." The listing's address is claude.com/marketplace/plugins/netsuite-suiteskills. Two of the skills it includes, one for finance and one for workforce, are set side by side here.

| | Finance skill | Workforce skill |
|---|---|---|
| Identifier | netsuite-suiteskills-finance | netsuite-suiteskills-workforce |
| Area named in the description | Finance and Accounting | Workforce |
| Tasks titled as reviews | Finance Controls Review, Financial Statement Review | Time Approval Review |
| Other named tasks | Expense Close Assistant, Match Vendor Credits to Bills, Cash and Liquidity, Executive Financial Reporting | Payroll Clarity Readiness, Absence Management Advisor, Benefits Portfolio Monitor, Time Entry Creation |

The six finance tasks in the table are ones the skill includes, and they should not be read as its full scope. The workforce description names five tasks and then tells Claude to select the matching runbook, a runbook being a written procedure for a task.

Both skills touch money, which makes the dividing line worth learning. Payroll Clarity Readiness and Benefits Portfolio Monitor are listed under netsuite-suiteskills-workforce. Expenses, vendor credits, cash, controls and financial statements are listed under netsuite-suiteskills-finance. The two time-related tasks, Time Approval Review and Time Entry Creation, both belong to the workforce skill.